**Am I imagining it, or do the pages and slides I generate with Claude Opus 4.8 keep coming out beige with fancy serif headlines?**

You're not imagining it. Claude Opus 4.8 has strong design instincts and a consistent default house style, which appears in both slide decks and web UIs. Its ingredients are:

- Backgrounds are warm cream or off-white, around `#F4F1EA`.
- Display type is serif, in faces such as Georgia, Fraunces, and Playfair.
- Individual words are accented in italics.
- The accent color is terracotta or amber.

To get a different look from Claude Opus 4.8, two approaches work reliably: give it a concrete alternative design spec, or ask it to propose several visual directions before it builds anything.